**Onboarding a junior dev to our Claude-on-Bedrock project tomorrow. What should their laptop have before we install any SDK?**

For Amazon Bedrock's `bedrock-runtime` endpoint, the starting assumption is an AWS account that already exists and has programmatic access configured. On the machine itself:

1. Install the AWS CLI at version `2.13.23` or newer. An older copy should be upgraded.
2. Set up credentials. One way is the AWS configure command. The other is to open **Command line or programmatic access** in the AWS dashboard and follow the directions in the modal window that appears.
3. Run `aws sts get-caller-identity` to confirm that the credentials work.

With those done, they can install an Anthropic client SDK or an AWS SDK such as Boto3.